An enforcement action on Claude Platform is a restriction or a ban that Anthropic places on one of your user profiles, the records you create for each end customer. For as long as the action is open, Anthropic can refuse some or all of the inference requests that carry that user profile's ID. The effect is limited to the one profile: requests from your other end customers aren't affected.